**Always start with the default model** is an option on a self-managed seat tier, meaning a tier that a Claude for government organization creates itself. Selecting it starts every new chat, task, and Code session in Claude Desktop on the tier's default model. It has two requirements: the tier must have a **Default model** set, and Claude Desktop must be version 2.110.0 or later.